Anthropic needs a way to tell whose request is whose when your own traffic and the traffic of several customers or applications reach Claude. The workspace alone doesn't settle it, since one workspace with Enterprise Frontier Safeguards (EFS) turned on may serve many customers. In the beta offering of EFS to customers, each request therefore carries the ID of an API record that identifies one customer or application, and that record is called a user profile.